The example prompt in Claude Code Action's external contributor review workflow, from the solutions guide `docs/solutions.md`, opens with three context lines: `REPO`, `PR NUMBER` and `CONTRIBUTOR`. The third is filled from `github.event.pull_request.user.login`, so the username of the pull request's author is part of what Claude sees. The workflow as written doesn't run on pull requests from forks.

```yaml
prompt: |
  REPO: ${{ github.repository }}
  PR NUMBER: ${{ github.event.pull_request.number }}
  CONTRIBUTOR: ${{ github.event.pull_request.user.login }}
```